"Claude for Life Sciences: Accelerating Discovery from Hypothesis to Breakthrough" is a webinar from Anthropic, offered on demand. Its subject is how pharmaceutical companies and research institutions are transforming their research and development (R&D) operations with Claude. Anthropic describes the organizations involved as leading ones in the field, and the session includes life sciences industry leaders speaking directly about how they are driving AI transformation at scale.